**Jump host message in Claude Desktop's SSH error details**

The jump host message appears in the details of the card "Your organization doesn't allow this SSH connection". It names two hosts:

```text
SSH host "bastion.corp.example.com" is not allowed by your organization's managed settings. It is a jump host on the way to "build01".
```

The first name, here `bastion.corp.example.com`, is the blocked jump host, an intermediate host on the route to the destination `build01`. To allow it, an administrator first reads Anthropic's warning about jump hosts and the allowlist, then adds that first name to `sshHostAllowlist`.